**Default access**, on a marketplace's page in **Organization settings** of a Claude Team or Enterprise organization, sets the availability of every plugin from that marketplace that has no setting of its own. Availability decides whether a plugin is hidden, installable, installed for everyone, or required. The marketplace-level value also covers plugins that join the marketplace later. For Anthropic's directory the choices are narrower: only **Not available** and **Available to install** are offered.